Reading along in a Slack channel and replying when it can help is something Claude does under two reply modes of the Claude Tag API, which is in beta for Claude Enterprise organizations only. If it's acceptable for Claude to stop reading by itself when the channel is quiet or busy, `reply_mode` can be `{"type": "automatic"}` (**Respond automatically** in claude.ai). If Claude should never stop reading by its own choice, the value is `{"type": "always_awake"}` (**Always awake**), although some channels might not offer that mode.